BlueFlame AI selected Claude specifically to meet the stringent requirements of financial institutions, according to Anthropic's case study of the company. CTO Ed Chu explained the choice this way: "Financial institutions have very low risk tolerance." He went on to say, "From a trust and security perspective, Anthropic was clearly ahead of the competition." BlueFlame provides document analysis to lean investment teams.